The `inference_geo` parameter, which selects US-only or global inference on the Claude API, is not supported by models earlier than Claude 4.6. Including it in a request to one of those models, such as Claude Opus 4.5 or Claude Haiku 4.5, returns a 400 error. Earlier models always use standard pricing, so the 1.1x multiplier charged for `inference_geo: "us"` on Claude 4.6 and later never applies to them.